**Granting access when a project uses both Claude offerings**

An administrator who has granted access to one Claude offering on Google Cloud still has to grant access to the other separately, even though both use Google Cloud credentials (Application Default Credentials included). Agent Platform IAM roles open Claude Models on Google Cloud (Google managed). The roles `roles/claude.admin`, `roles/claude.user` and `roles/claude.viewer` are the ones for Claude Models on Google Cloud (Anthropic managed).